A Linux SSH host prepared for Claude Desktop should be treated as compromised if `/`, `/usr` or `/usr/libexec` isn't owned by root or is writable by another account. A faulty owner or mode further down can be repaired by rebuilding: as root, record which versions of the remote server and Claude Code the folder contains, remove it, and reinstall every one of them. That repair applies to the preinstall folder `/usr/libexec/claude-desktop-ssh` and the folders within it.